**How to Fill In the Plant-Side Containment Entries with `ncr-writeup`**

In Anthropic's Claude for Manufacturing plugin, the `ncr-writeup` skill builds a containment plan, a list of where suspect parts are and what to do about them, for each nonconformance report (NCR). Two of its five locations are inside the plant. The skill handles them as follows.

1. **Read the `inventory` tab before the ERP**, the plant's enterprise resource planning system. The tab shows on-hand quantity by part and location. If the tab is missing, do not take that to mean zero on hand.

2. **Fill in `wip_at_machine`**, the work in process. Look at `inventory` rows at the cell or machine, plus `production_output`. The typical action is to stop the next operation and hold the parts at the cell, and the usual urgency is immediate.

3. **Fill in `finished_goods`.** Look at `inventory` rows at a warehouse or cage location. The typical action is to move the parts to quarantine and tag them with the NCR reference, usually the same day.

4. **Record whether anyone has looked.** `qty: 0, checked: true` says that somebody looked and there are no parts there. `qty: 0, checked: false` says that nobody has looked, so the location is not clear and not contained. `installed_at_customer`, one of the locations outside the plant, is very often unchecked because the plant's records cannot answer it, and it is written that way rather than left out.

5. **Cite where each quantity came from.** Name the `inventory` row, shipment record or `production_output` row. Someone will need to go and stand in front of that quantity.

6. **Leave `owner` null.** The field is required but holds no name, because a person who knows who is on shift assigns the actions and the skill does not guess.